A developer adding a multi-step feature with the Claude API can borrow a recipe that has already proven successful for many engineers. Recognizing which recipe applies doesn't produce a working feature, because the implementation code remains the developer's to write. These repeatable recipes are workflow patterns, and evaluator-optimizer, a loop where a grader accepts a producer's output or returns feedback on it, is one example.